The `cold-start-interview` skill in Anthropic's litigation-legal plugin, part of the claude-for-legal repository, tells users to connect a research tool before their first matter. The skill ties citation handling to that connection. Without a research tool, Claude is to flag every citation as unverified; with one, it is to verify citations against a current database. In Cowork the tool is connected under Settings → Connectors. In Claude Code the user authorizes it when a skill prompts for it.